**Deferring input with tool search or skills**

Deferral is a way to cut input tokens on the Claude API by holding content back until it is wanted. Tool search applies it to tools: deferred tool definitions stay outside the model's context until Claude loads the ones it needs. Skills apply it to instructions in the same manner. Either mechanism can add a call or add tokens elsewhere, so an eval should determine whether it is kept.